# Briefing: What `/analyze-bond-basis` Does and What It Delivers

**Where it lives.** Anthropic's GitHub repository anthropics/financial-services contains a partner-built plugin called the LSEG Financial Analytics Plugin, and `/analyze-bond-basis` is one of its commands. The command file describes itself this way:

```
description: Analyze the bond futures basis with CTD identification, implied repo rate, and basis trade assessment
argument-hint: "<bond future RIC e.g. FGBLc1>"
```

**What it is for.** CTD stands for cheapest-to-deliver, and a RIC is the code that identifies the futures contract. The command prices a bond future, finds its CTD bond, calculates gross and net basis along with the implied repo rate, and evaluates opportunities for a basis trade.

**How it proceeds.** Seven steps make up the workflow:

1. Gather input.
2. Price the bond future.
3. Price the CTD bond.
4. Compute the implied repo rate.
5. Track the historical basis.
6. Add sovereign credit context.
7. Synthesize the report.

**A caveat on the repo comparison.** In step 4 the repo figure is a proxy. Claude is told to call `interest_rate_curve` (list, then calculate) for the future's currency, treat the short-end rate as the repo proxy, and compare the implied repo rate it computes with market repo.

**What the reader receives.** The command asks Claude to put the trade assessment and the implied repo comparison at the top, ahead of the detailed analytics tables. The recommendation is long basis, short basis or neutral. Alongside it are a future summary table, CTD bond analytics, historical context, and a basis calculation table giving gross and net basis and implied repo versus market repo.